# How to run the first checks for CI test failures (On-Call Kit example)

The example triage reference `skills/triage/references/test-failures.md` in Anthropic's On-Call Kit (anthropics/oncall-kit) gives four first checks for failing continuous integration (CI) tests. Its content is fictional and meant to be replaced with a team's own. Run the checks in order, and stop as soon as the timeline explains the symptom.

**Step 1: Scope it.** Ask the metrics source for the failure rate by pipeline over the last 6 hours and compare it with the same window yesterday. The aim is to learn whether one pipeline or all are affected, and whether one test or many.

```
(query: {{metrics}} → ci.test.failure_rate by pipeline)
```

**Step 2: Build the timeline.** Find when the rate moved, then list everything that changed in the preceding 2 hours. That list covers deploys of CI-infrastructure services, config or flag changes, merges to the pipeline definitions and runner-image updates.

```
(sources: {{deploys}}, {{code}} — recent merges to ci/ paths)
```

**Step 3: Run the silent-skip check.** This step applies when the report is "tests not running". Diff the set of tests executed on the last good build against the set executed on the current build. If the executed set is shrinking while the pipeline stays green, the fault is a skip or filter bug, not a test bug.

**Step 4: Read one failure honestly.** Pick one representative failure and pull its full log from the log store rather than relying on the summary line. The reference warns that infrastructure failures, such as OOM (out of memory), timeouts and image pulls, "masquerade as test failures constantly."